**Q: For `pause_turn`, do I owe Claude an empty `tool_result` or some "please continue" message?**

Neither is needed. On the Claude API, `stop_reason == "pause_turn"` means a server-side tool reached its iteration limit, so the turn stopped partway and has to be resumed. A manual loop in the Python SDK appends the assistant turn by itself and sends the request again, without any `tool_result` message:

```python
# inside `while True`, after response = stream.get_final_message()
if response.stop_reason == "pause_turn":
    messages.append({"role": "assistant", "content": response.content})
    continue
```

Place this branch ahead of the check that breaks when a response has no `tool_use` blocks, or the loop may exit on a paused turn. The Python tool runner resumes `pause_turn` on its own from `anthropic` 1.1.0.